Two certificate authorities (CAs) appear on the admin page for a furniture importer's connection between claude.ai and its customs-paperwork server, but the team recognizes only one fingerprint. The quick fix under discussion is to remove the stranger and move on.

For an MCP tunnel in Claude Enterprise, an unaccounted entry under **Certificates** on the tunnel's page calls for two stages. First, work with an Owner (Owner or Primary Owner) through the procedure for revoking an unused certificate. It begins by ruling out an old CA that one of the tunnel's installs still serves, which would explain the entry.

If the CA is still unexplained after that check, also follow the response for a compromised MCP tunnel. This applies even if the Owner has already revoked the CA. The holder of a setup token can add a CA until the token is revoked or expires, and revoking the token leaves that CA in place.